The Step 1 skeptic round in Run 1 of the Claude Code Migration Kit (toml 0.10.2, Python to TypeScript) had reviewer agents check the migration inventory. It confirmed 20/20 rows but found 7 evidence-quality defects, including off-by-one citations and a row claiming Python and JS "misbehave identically" where Python raises TypeError and JS silently no-ops. A dynamically created sentinel class, which TypeScript cannot express, surfaced as UNKNOWN and led to rulebook amendment A1, a Symbol brand.